Marcus keeps the inventory of third-party software for his engineering department. A team has started using Anthropic's AI-based pull request security checker, and his spreadsheet has an empty cell for the terms under which its code is published.

The tool is the Claude Code Security Reviewer, a GitHub Action that uses Claude to analyze code changes for security vulnerabilities. Its code is in the GitHub repository anthropics/claude-code-security-review, and that repository is released under the MIT License. The README states this in its final part, headed "License", with the line "MIT License - see LICENSE file for details."

Marcus can therefore enter "MIT License" in his inventory for anthropics/claude-code-security-review. The README names the license without reproducing its terms, so for the details he should open the file named `LICENSE` in the repository.